**Admin API for project tags: availability**

The Admin API for project tags, part of the Claude Admin API, is in beta for eligible Claude Enterprise organizations. It includes the List Project Tag Keys endpoint, `GET /v1/organizations/apps/project_tag_keys`, which returns an organization's tag keys for projects. If the organization making the request doesn't have access to project tags, the endpoint responds with `404`. A request that omits the header `anthropic-beta: ce-project-tags-2026-10-09` receives that same status code.